**Describing a worker for the main agent to delegate to**

Suppose an orchestrating agent should hand research questions to a specialist with its own instructions and its own set of permitted tools. The specialist needs a statement of when delegation is appropriate (`description`), its instructions (`prompt`), an allowlist such as `["mcp__myserver__tool_name"]` (`tools`) and, optionally, a model override (`model`). The Claude Agent SDK for Python calls this specialist a sub-agent, and the class that holds these fields is `AgentDefinition`.

```python
from claude_agent_sdk import AgentDefinition

researcher = AgentDefinition(
    description="When the orchestrator should delegate to me",
    prompt="You are a research analyst. Given a question, ...",
    tools=["mcp__myserver__tool_name"],
    model="haiku",
)
```